The default `methods` of a Claude Tag allow entry are `GET`, `HEAD` and `OPTIONS`, and that default can remove access. In an Anthropic-hosted environment, a host that Claude reached only through the environment's network access setting becomes limited to those three methods once an entry like the one below is added to a Bundle. A `POST` to the host is then refused unless a different allow entry or a Bundle credential matches it. The Claude Tag API is in beta for Claude Enterprise organizations only.

```json
{"match": {"hosts": ["api.example.com"]}, "action": {"type": "allow"}}
```